**A tuned config file meets a new model**

A config file that still holds the effort value picked for the previous model carries an untested assumption into a Claude API migration. The same level name may now buy a different amount of tokens, and the incoming model may default to another level altogether. The fix is a fresh effort sweep: begin at the default of the model being adopted, replay the sample requests at each `output_config.effort` level, and choose from the new cost and quality results.